Getting the Claude Code extension into VS Code without searching for it takes two actions: open an install link, then click **Install** on the page that comes up. The link begins with `vscode:` and ends with the extension's identifier, `anthropic.claude-code`. Written out in full, the VS Code install link is:

```
vscode:extension/anthropic.claude-code
```